Case names in the eval for a Claude-powered shipping-label parser contain spaces and colons, and the runner cleans them up to build file paths. The developer is about to copy the original names from her spreadsheet into the list of which cases are studied and which are held out.

In eval hill-climbing, that list belongs in `_state.json`, and the IDs must be written exactly as they appear in the `prompt_id` field of `baseline/results.jsonl`, the results of the unmodified app. A runner that sanitizes ids for file paths keys its rows on the sanitized form, so the spreadsheet names would not match those rows. She should take the IDs from the baseline results instead. After recording the split, she fixes it once and does not change it in later rounds.